At a university research lab, Dr. Okafor's assistant keeps a spreadsheet of students to give access to the lab's Claude Platform space. It has columns for name, email, department and start date, and she wonders which of them an automated import must send.

None of those columns maps to a parameter. The Claude API's Create Workspace Member endpoint (`POST /v1/organizations/workspaces/{workspace_id}/members`), which adds a user to a Workspace, defines two body parameters. `user_id` is a string with the ID of the User, and `workspace_role` is the role that the new Workspace Member receives. The spreadsheet therefore needs one column for each:

```json
{
  "user_id": "user_01WxYzAbCdEfGhJkMnPqRsTu",
  "workspace_role": "workspace_developer"
}
```

The lab's Workspace ID goes in the path. For the role column she can choose `workspace_admin`, `workspace_developer`, `workspace_restricted_developer` or `workspace_user`; `workspace_billing` is not allowed.